**`delegate-methods.md` in the Zoom plugin**

`skills/video-sdk/windows/references/delegate-methods.md` is a Windows Video SDK reference file in the Zoom plugin for Claude, found under `partner-built/zoom-plugin` in the GitHub repository anthropics/knowledge-work-plugins. It lists the callback methods of `IZoomVideoSDKDelegate` and supplies a C++ template meant to be copied and filled in. Each callback in that template is declared with `override`:

```cpp
class MyDelegate : public IZoomVideoSDKDelegate {
public:
    void onSessionJoin() override {
        // Called when successfully joined session
    }
    // remaining callbacks follow
};
```